Review, ownership and hiring are the three bottlenecks whose change at Anthropic is the subject of one Code with Claude session, along with the norms the company rewrote to keep shipping. That session, which was recorded, is about running an AI-native engineering org. Its speaker is Fiona Fung, whose title is Leader for Engineering and Product for Claude Code and Cowork.